# How to mask, guide and measure a co-browsed form

These steps follow the Form Completion Assistant use case in the partner-built Zoom plugin (Anthropic's knowledge-work-plugins repository), where a support agent views a customer's form live through the Zoom Cobrowse SDK.

**1. Hide sensitive fields.** Full masking is the use case's recommended privacy pattern, meant for SSNs, passwords, credit cards and medical records. Inside the `piiMask` settings object, set `maskType: "custom_input"` and `maskCssSelectors: ".pii-mask, .sensitive, [data-private]"` so that matching fields are completely hidden.

**2. Style the agent's annotations.** The agent highlights fields to guide the customer, and those marks show up on the customer's screen. The example's `.agent-highlight` class uses `border: 2px solid #0e72ed` and `box-shadow: 0 0 8px rgba(14, 114, 237, 0.6)`.

**3. Expose validation status.** Attach a `"blur"` listener in capture mode, which the final `true` selects, so the agent can see errors and give guidance:

```javascript
form.addEventListener("blur", (e) => {
  if (e.target.validity.valid) {
    e.target.classList.add("valid");
  } else {
    e.target.classList.add("invalid");
  }
}, true);
```

**4. Record the outcome.** Call `analytics.track("form_completion", metrics)`. The `metrics` object holds `formType`, `assistanceRequested`, `assistanceDuration` in seconds, `stepWhereHelpRequested`, `completionRate` (1 for completed, 0 for abandoned), `timeToComplete` in seconds, `fieldsModified` and `validationErrors`.

**5. Follow four metrics.** The use case names form abandonment rate, time to complete, error rate per form, and customer satisfaction, expressed as CSAT and NPS. For the first three it sets unassisted numbers beside assisted ones, such as 3.2 versus 0.8 errors per form. Treat those numbers as illustrative, since the use case does not say where they come from.